**How `rm -rf "$TMPDIR/mnt"` can delete `/mnt`**

A path such as `"$TMPDIR/mnt"` looks like a subfolder, but with `$TMPDIR` expanding empty it collapses to `/mnt`. A variable followed by `tmp`, `usr`, `Users`, or another common top-level directory name carries the same risk. Claude Code therefore classes an `rm` or `rmdir` on a shell variable followed by one such name as a critical-path removal, its term for a deletion aimed at a directory it protects, such as a top-level directory under the root.